**Python Claude Agent SDK: my tool is called `tool_name`, so I put `"tool_name"` in `allowed_tools`. Correct?**

Use the prefixed name instead. Tools bundled with `create_sdk_mcp_server` are named `mcp__<server_key>__<tool_name>`, with double underscores between the parts. The `server_key` is the dict key that you choose in `mcp_servers={...}`.

```python
from claude_agent_sdk import ClaudeAgentOptions

options = ClaudeAgentOptions(
    mcp_servers={"myserver": my_server},
    allowed_tools=["mcp__myserver__tool_name"],
)
```

In this example `my_server` is the object returned by `create_sdk_mcp_server`. Its key is `"myserver"`, so the tool becomes `mcp__myserver__tool_name`. Because the middle part comes from the dict key, a different key produces a different full name. The same full form appears in a sub-agent's allowlist, as in `tools=["mcp__myserver__tool_name"]` on an `AgentDefinition`.